Which workspace is a Claude API call meant for? When a C# application authenticates with a personal or service account API key that is scoped to the organization, the request itself has to carry the workspace ID. The Anthropic C# SDK has an option for picking the workspace request by request, and the header in which the ID is set is `anthropic-workspace-id`.